Through the Summ connector, a user can ask an AI assistant to check three kinds of reports: capital gains, income and inventory. The Claude marketplace listing says these can be checked for any tax year. The same connector to the Summ crypto tax service also lets the user review their tax settings and see how those settings affect a calculation.